Randomising which response appears as A and which as B for every example is one way to protect a pairwise comparison scored by a model. Another is to judge each pair two times, swap the order on the second pass and average the two results. Both guard against a judge model's systematic preference for one slot, whatever the responses say. Anthropic's eval-audit-and-sweep skill, written for the "Picking the Right Model" workshop, calls this tendency position bias in its audit checklist, `audit.md`.